**Auto mode: the February 16, 2027 deprecation**

Auto mode, a feature used in Claude products such as Claude Code and Claude Desktop, is the subject of a deprecation notice that Anthropic posted on December 18, 2026. The notice says that starting February 16, 2027, auto mode will require server-side safety checks and that client-side checks will stop working. Anthropic asks anyone who wants to keep using auto mode to do two things before that date: update their Claude products, and check any LLM gateway that their requests pass through.